**I deleted a Claude Tag bundle last week and assumed everything Claude remembered went with it. Was I wrong?**

Yes. Deleting a Claude Tag bundle, with **Delete bundle** in the menu on the bundle's page, removes the credentials in that bundle and revokes them everywhere the bundle applied. Memory, routines, and session transcripts all stay. Sessions already running may also keep a revoked credential for a short window before the change propagates.

If your aim is to delete a Slack channel's stored data, use a different action: choose **Remove this scope** in the **⋯** menu on that channel's page, if it's listed there. That deletes the channel's sessions, memory, routines, and published artifacts.